Thirty-day retention, labeled **Standard data retention**, is one of two conditions that make a Claude Platform workspace eligible for the organization's own encryption key. Using Enterprise Frontier Safeguards (beta) is the alternative. A workspace that meets neither condition can't have a key attached. Organizations with zero data retention (ZDR) need to account for this restriction when adopting CMEK, or customer-managed encryption keys.